**Poll-driven push and direct emit in MCP Events**

Poll-driven push and direct emit are the two push-mode patterns in the non-normative SDK guidance of SEP-3415, the Model Context Protocol (MCP) Events Extension (2026-10-05). Poll-driven push is the default: the SDK keeps an internal polling loop for each push subscription, periodically calls the author's check function, and writes events to the stream. Direct emit has the server call `server.emit()`, and the SDK routes the event to active push streams with matching subscriptions. Using `server.emit()` for an event type enables real-time push and webhook delivery with no internal polling loop.